A team that wants a smaller Claude API bill should first take the savings that leave output quality intact, and only afterward consider changes that give up capability. The first group is called the free wins and has five members: prompt caching, input-token hygiene, loop hygiene, output-token hygiene and batch processing. The second group, worked later, is the tradeoff levers: budgets, effort, model choice and multi-model architectures. Switching to a cheaper model, for example, waits until caching and batching have been considered.